The Supabase plugin for Claude Code includes database branching among its key features, and the feature is intended for development workflows. The plugin's marketplace listing describes database branching as experimental. It is the only capability in that list of key features to carry the label; SQL query execution and Edge Function deployment, for example, do not.